**Files covered by Claude Code's on-demand per-file size limit**

Claude Code's per-file size limit, applied to on-demand files since v2.1.309, covers three groups of instruction files:

* `CLAUDE.md` and `CLAUDE.local.md` in a subdirectory of the directory where you started Claude Code, along with the files they import with `@path`
* Rules files in a subdirectory's `.claude/rules/`
* Path-scoped rules in the project's `.claude/rules/` or in `~/.claude/rules/`

Claude receives only the start of any such file that exceeds the limit.